An insurance-quoting agent does several kinds of work for each brokerage: it answers questions, measures prompt size, and has Claude run code to crunch premium tables. The team is sorting out which calls can go on the brokerage's own credential.

In Linked billing on Claude Platform OAuth (a Beta Service), a customer's OAuth access token is accepted only on `/v1/messages`, `/v1/chat/completions`, `/v1/messages/count_tokens` and the Models endpoints. Answering questions, counting tokens and calling the Models endpoints therefore fit the brokerage's token.

The premium crunching is different if it uses billable code execution, because such requests can't bill a customer. Those go out as the operator service account, the app's own credential. The same applies to any request on another endpoint and to any request that the team itself pays for, such as an internal test of a new prompt.